The **Continue with Claude** dialog box is off by default for a connector's listing. It is the part of signing in with Claude (beta) that offers sign-up with a Claude account as a person adds a connector in Claude. To have it turned on, the developer asks Anthropic. Its reach is still limited after that, because some people never see it, including members of Claude Enterprise organizations and people on the Claude mobile apps.